# Checklist of Limits in Claude Code 2.1.251

Some entries in the Claude Code 2.1.251 release describe things that the tool does not do. Five of them are collected here.

1. **Background subagents do not stream their work to Remote Control clients.** Subagents, the workers inside a session, run in the background by default, and clients see only their status. Live streaming of tool calls and results was added for foreground subagents.

2. **Cloud routines cannot take MCP servers configured in Claude Code.** The `/schedule` command states this in 2.1.251, in place of the bare "No MCP connectors" message that it gave before.

3. **A project's settings file cannot set certain directory variables.** The `env` block of project-level `.claude/settings.json` no longer sets any of these:

   ```
   CLAUDE_CONFIG_DIR
   CLAUDE_CODE_TMPDIR
   TMPDIR
   TMP
   TEMP
   ```

   The places to set them are your shell, your user settings, or managed settings.

4. **Sandboxed commands cannot redirect or replace their output files.** The release reworked how the output files of Bash commands are created and read back when those commands run in the sandbox.

5. **Six languages have no syntax highlighting.** Highlighting was removed for 1c, gml, isbl, mathematica, maxima, and sqf, which the changelog calls rarely used. The removal made the binary 2.5 MB smaller. Another entry in the same release, on install size, reports that the native binary is about 5 MB smaller.